**Inspection worked last week and doesn't now**

If the Claude Office add-in could be inspected on a Mac last week and no longer can, suspect an Office update. Anthropic's `claude-for-msft-365-install` plugin warns in its debug command that such updates undo the Office developer extras step without any notice, and it advises repeating the `defaults write`. With the app quit, the Excel version is:

```bash
defaults write com.microsoft.Excel OfficeWebAddinDeveloperExtras -bool true
```

Use `com.microsoft.Powerpoint` or `com.microsoft.Word` for the other apps. The value being restored is `OfficeWebAddinDeveloperExtras`, the first of three gates for Safari Web Inspector.